"Something went wrong, start over" is the only message that a farmers' market stall-booking site shows when it can't identify a vendor who is joining through its Claude connector. Vendors lose their place whatever the cause was.

Connector sign-up, part of the beta service for signing in with Claude, calls for two different recoveries. The step that failed is your sign-in request, which goes to `auth.claude.com` and asks who the person is. Look at how it failed:

* It returned `access_denied`: show your login page with a way to cancel. A cancel leads to a redirect with `error=access_denied`.
* It failed for any other reason: offer to try again. If it still fails, redirect with `error=server_error`.

In both cases, keep Claude's request, the saved authorization request that asks for access to the vendor's account. Those redirects use its `redirect_uri` and `state`.